Extended thinking, which sets a per-request thinking budget through `budget_tokens`, is available on Claude Opus 4.5 and Claude Haiku 4.5 across five partner offerings of the Messages API. These are Amazon Bedrock (bedrock-runtime), Claude Platform on AWS, Claude Models on Google Cloud (Anthropic managed), Claude Models on Google Cloud (Google managed) and Microsoft Foundry hosted on Anthropic.